Conversations that vanish from chat history in the Claude add-ins for Microsoft Office after a connection change are not set aside indefinitely. Suppose IT adds a gateway in front of Vertex AI, or a bootstrap endpoint delivers a new LLM gateway URL, and a user keeps working. Each newly saved conversation joins the hidden ones in the same count, and the oldest are deleted as the new ones arrive. The cause is the retention limit of 50 conversations that each app keeps.